**Seeing `auto` denials from subagents in Claude Managed Agents**

*"I'm counting denied tool calls for a dashboard. I heard subagent tool requests get copied to the primary thread, so one stream should be enough, right?"*

One stream will undercount. Claude Managed Agents (beta) cross-posts a subagent's request to the primary thread when it needs your client: a call paused for approval (`always_ask`, or `auto` with no determination) or a custom tool result. A call the server denies under the `auto` permission is not cross-posted. Its event and its error tool result appear only on the subagent's own thread stream.

For the dashboard to include those denials in a multiagent session, read each subagent's thread stream as well as the primary thread.